**Q: So in Anthropic's feature-request example, Claude Tag just queried the product-feedback hub directly and pulled the list?**

No, the product-feedback hub blocked Claude's direct access. For Steph Soderborg's search at Anthropic, Claude Tag (Claude working inside Slack) surfaced hub items through Slack cross-references instead. It ran about 20 search variants across several channels and the wider workspace to find people who had asked for the feature for a customer. Another internal assistant had already posted a first-pass list, and Claude folded that in and deduplicated the two lists. These details come from Anthropic's August 28, 2026 article "How Anthropic employees use Claude Tag."